**Can anyone get zero data retention from Anthropic? I'm new to the Claude API and trying to work out who qualifies.**

No, it is limited. Some Claude Platform (Claude API) customers and some Claude Code for Enterprise customers may have a zero data retention (ZDR) arrangement, and each one is subject to Anthropic's approval. ZDR means that Anthropic does not store the customer's inputs or outputs, except where needed to comply with law or combat misuse or harm. Being a Claude API customer doesn't give you ZDR on its own. Anthropic reviews and applies ZDR requests per organization, and its Sales Team is the contact for current or prospective customers who want to ask about it.